To support investment and advisory work, one product on the Claude Marketplace says it analyzes markets, competitive landscapes, business models and key trends. This capability is headed "Research companies and industries" in the product's listing. The product is Rogo, which is powered by Claude and categorized as a finance research platform.